A regional IT director for a hotel group wants Claude Office add-in traces from European staff to reach one collector and traces from American staff to reach another. He first thinks of storing the collector address on each employee's Microsoft account.

That route is closed. In the `claude-for-msft-365-install` plugin, some per-user settings travel as Entra extension attributes inside the sign-in token, but Anthropic's Entra app doesn't carry the `otlp_*` keys as extension attributes. Setting `otlp_endpoint`, `otlp_headers` and `otlp_resource_attributes` in the manifest doesn't split traffic either, because manifest values apply one collector across the whole organization. Per-user telemetry routing belongs in the bootstrap endpoint. This is the HTTPS service he hosts and names in `bootstrap_url`, whose per-user JSON overrides manifest values when the add-in starts.